The 5-minute prompt cache can expire while Claude is still producing a long response. For Resumable Messages, the beta feature that continues a paused turn with a resuming request, expiry has a billing effect: the resuming request writes the prompt to the cache again. Its usage then includes a new cache write for a prompt that had already been cached earlier in the turn.